**Q: Honest question: when is it worth setting up Claude Code custom subagents with their own skills, instead of just telling Claude what to check each time?**

The pattern works well in three situations. One is isolated task delegation, where you want a task handled separately by an agent with specific expertise. Another is when different subagents need different skills, for instance a frontend reviewer and a backend reviewer, each naming its own set in the `skills` field of its agent file. The last speaks to your question directly: you want standards enforced in delegated work without relying on prompts. Listed skills load in full when the subagent starts, so they are present each time you delegate to it.